Standard statements, learning components and standards progressions each have a tool named for them in one K-12 plugin in the Claude marketplace. The names are `find_standard_statement`, `find_learning_components_from_standard` and `find_standards_progression_from_standard`, respectively. Together these three make up the full tool list shown for Learning Commons, a plugin that connects to Claude.